Leila is building her first Claude Code plugin, with two entries in its `commands/` folder, one `SKILL.md` skill, and one agent. It is her only active plugin. After reloading it she sees three skills, where she expected one, and an agent count well above one. She suspects that something was duplicated.

The numbers in the `/reload-plugins` summary line are counted more broadly than she assumed. The skills count includes every skill that a plugin provides, which means its `commands/` entries as well as its `SKILL.md` skills. Her two commands and one skill correctly add up to three. The agents count is the number of agents loaded in the whole session, and it includes agents that come from somewhere other than plugins. A high agent figure therefore does not show that her plugin defined extra agents.